Which credentials should a machine have before it runs Terraform against Claude on a cloud platform? For Claude Platform on AWS or Claude Managed Agents on Amazon Bedrock, it needs AWS credentials, reachable through the default AWS credential provider chain or a profile set in `aws_profile`. For Claude Models on Google Cloud (Anthropic managed), it needs Application Default Credentials. The Anthropic Terraform provider tells these cases apart by the `platform` argument, which is `"aws"`, `"bedrock"` or `"google_cloud"` respectively.